Getting a meeting-ready retro and a usable on-call handoff from one request takes four instructions. Point Claude at the inputs: the just-closed Linear cycle plus two weeks of #team-platform and #oncall-platform. Define the retro as "shipped, slipped with reasons, themes worth discussing" and the separate handoff as "open alerts, toil, what the next rotation should watch." Invite quotes where they help. Cap every section at what a 30-minute meeting can discuss. Together these make up the sample retro prep prompt for Claude Cowork.